As deal stages multiply, more records end up parked in the wrong one, and an owner who has no CRM is better served by knowing the next action than by a fine-grained classification of the sales pipeline. On that reasoning, Anthropic's Small Business plugin limits a deal to New, Quoted, Won or Lost, choosing four stages over eight. The limit applies to the lightweight CRM that Claude builds under the crm-autopilot skill.